Cancer genomics data comes from TCGA, gene expression by tissue from GTEx, and links between genetic variation and disease from ClinVar. Genome-wide association studies are collected in GWAS Catalog, and Online Mendelian Inheritance in Man is known as OMIM. A Claude Desktop App user can give Claude access to all five third-party sources with the ToolUniverse desktop extension, whose role is limited to integration and which disclaims responsibility for their accuracy, completeness, and availability.